When an HTTP request to Anthropic's Messages API cannot be sent, the Rust client from the Model Context Protocol (MCP) client tutorial returns an error labeled "Anthropic request failed". That label comes from the last step of the request chain, after the POST has been given its two headers and JSON body and the send has been awaited. The step that attaches the label is `.context("Anthropic request failed")?`, which closes the chain inside the `request_model` method:

```rust
    .post(format!("{}/v1/messages", base_url.trim_end_matches('/')))
    .header("x-api-key", api_key)
    .header("anthropic-version", ANTHROPIC_VERSION)
    .json(&request)
    .send()
    .await
    .context("Anthropic request failed")?;
```